**Where to read more on prompting for frontend design**

Anyone looking for detailed guidance on writing prompts that yield high-quality frontend design gets a pointer from the README of the Frontend Design plugin, Anthropic's `frontend-design` plugin in `claude-plugins-official`. The link leads to the anthropics/claude-cookbooks repository on GitHub, where the file `prompting_for_frontend_aesthetics.ipynb` sits in the `coding` folder. The README's name for this notebook is the Frontend Aesthetics Cookbook.